**Q: How can I tell whether my pre-warmed cache was actually used by the real Claude API request?**

Look at `cache_read_input_tokens` in the response's `usage`. With speculative prompt caching, where a 1-token request fills the cache while the user types, a hit appears as tokens read from the cache rather than created. In Python:

```python
print(response.usage.cache_read_input_tokens)
print(response.usage.cache_creation_input_tokens)
```

The Claude Cookbook demo, published May 15, 2025, showed the contrast. The request sent on a warm cache reported 151,629 cache read input tokens and 0 `cache_creation_input_tokens`. The standard request, which had no warming, reported the reverse: 0 cache read tokens and 151,629 cache creation tokens.